When a company's charter says nothing about quorum, the default rule in the applicable state corporate law for that type of entity has to be researched. That research follows an initial check of the charter and bylaws for the quorum requirement. What was confirmed then goes into the drafting notes with both source and pinpoint. Claude receives these instructions from the attendance step of the board-minutes skill in Anthropic's corporate-legal plugin.